**Restricting where Claude API requests originate**

Fixed public IP addresses under your control, together with use of the first-party Claude API, make it reasonable to restrict where requests may originate. The risk is an incomplete list, since overlooked addresses can end up locked out. Teams hardening a deployment on the Claude Managed Agents beta can treat this measure as optional. It is configured by an organization admin and is known as the organization's IP allowlist.